**Making the stricter Claude Code configuration win**

If a member belongs to both a tightly restricted group and a more permissive one, just one of the two Claude Code configurations reaches them, namely whichever is placed higher. An Owner on an Enterprise plan who wants the strict or more specific settings to prevail should put those groups first. The order is changed by dragging the group configurations on the Managed settings page, the step known as ranking the groups. Organizations with HIPAA enabled can't use group configurations in server-managed settings yet.